Lena, a product manager, is asked by her director what the team gains by opening its meeting notes and specs to the AI agents it works with. She needs concrete payoffs.

Anthropic lists three in its article "Building effective human-agent teams" (June 24, 2026), arguing that a high degree of transparency has a reward. First, agents that can read decisions from team meetings won't suggest tasks or projects that were deprioritized. Second, agents with access to product specs beyond their own team can recommend patterns that have succeeded for others. Third, because agents read enormous volumes of text far faster than humans do, they routinely surface relevant work that humans would otherwise have missed. Anthropic adds that it leans heavily on its agents to stay informed and coordinated in a busy, fast-moving industry.